**Claude can't update its own configuration file**

Priya maintains a logistics company's backend, and her team keeps Claude Code confined to the project folders. She asks Claude to tweak one of Claude Code's configuration files, and the tool call fails:

```text
<path>: Writes to Claude Code settings files are blocked while permissions.blockWritesOutsideWorkingDirectories is on, because a settings file can lift that block. While a managed settings folder cannot be resolved, any .json file counts as one.
```

Two conditions produce this error in Claude Code. The file is one that Claude Code treats as a settings file, and `permissions.blockWritesOutsideWorkingDirectories` is on. That setting stops Claude from writing outside the session's working directories. A settings file is able to lift that block, so Claude Code refuses Claude's writes to settings files while the setting is active. Priya can make the change by opening the settings file and editing it herself.